**Q: I thought `set_permission_mode` in the Claude Agent SDK for TypeScript took whatever string I sent. Now a mistyped mode gives me an error. What changed, and is `'manual'` a valid value?**

Older versions did silently adopt modes they didn't recognize. Version 0.3.214 of the TypeScript SDK ended that: `set_permission_mode` began rejecting unrecognized permission modes with an error, so a typo now surfaces immediately. As for `'manual'`, it is valid. It was introduced in 0.3.200 as an alias for the `'default'` permission mode in SDK inputs, and 0.3.214 made the alias accepted at every ingress, meaning every point where a mode can be passed in.